**"Async tools" means I have to port my Python agent to `AsyncAnthropic` and asyncio, correct?**

No. Async tools on the Claude Messages API let you answer a slow tool call with `"status": "running"` and deliver the result later, and the feature is unrelated to async functions such as `AsyncAnthropic`. Anthropic's Python loop uses the synchronous client and puts slow work on a thread pool:

```python
from concurrent import futures
import anthropic

client = anthropic.Anthropic(max_retries=10)
executor = futures.ThreadPoolExecutor()

response = client.messages.create(model="claude-opus-5-6", max_tokens=16000, tools=tools, messages=messages)
```

Copy the `max_retries=10` too. The SDK's default is 2, and with that setting a short API overload would end the loop while a call is still running. Async tools need no beta header of their own.